`POST /v1/skills` and `GET /v1/skills` are the endpoints of the Skills API, one of the APIs included in the Claude API at `https://api.anthropic.com`. Developers use the Skills API to create custom agent skills and to manage them.

```http
POST /v1/skills
GET /v1/skills
```

It is distinct from the Agents API at `/v1/agents`, a beta API that defines agent configurations for Claude Managed Agents.